The provider protocol in Apple's Foundation Models framework acts as a filter between the Claude Messages API and a Swift app. Claude for Foundation Models, a package in beta, surfaces each Messages API capability that this protocol is able to express. Any feature for which the protocol has no representation is unavailable through the package. Streaming, guided generation and tool calling work through `LanguageModelSession`, whereas stop sequences and token counting are among the features that do not come through.